**Can one curl command give me a Claude Managed Agents cloud environment with limited networking that still permits package managers and MCP servers?**

Yes. Post to `/v1/environments` with a `name` and a `config` object whose `type` is `"cloud"`:

```bash
HEADERS=(
  -H "Content-Type: application/json"
  -H "x-api-key: $ANTHROPIC_API_KEY"
  -H "anthropic-version: 2026-10-21"
  -H "anthropic-beta: managed-agents-2026-04-01"
)

curl -X POST https://api.anthropic.com/v1/environments \
  "${HEADERS[@]}" \
  -d '{
    "name": "my-dev-env",
    "config": {
      "type": "cloud",
      "networking": { "type": "limited", "allow_package_managers": true, "allow_mcp_servers": true }
    }
  }'
```

Two separate `type` fields appear in the body. The one directly under `config` selects a cloud environment, and the one inside `networking` selects limited networking. The booleans `allow_package_managers` and `allow_mcp_servers` sit inside `networking` as well. Managed Agents is in beta, which is why the `anthropic-beta` header is part of the call.